**My iOS app does receive the rejoin URL for a Zoom contact center session, yet the rejoin call fails. I suspect it's either my URL scheme or that I'm calling rejoin before things are set up. Is that the right place to look?**

It is. Those are the two causes given by the iOS Common Issues page in the contact-center skill of the Zoom plugin for Claude, a partner-built plugin in anthropics/knowledge-work-plugins. When a rejoin URL arrives but the rejoin fails, the page points to a URL scheme mismatch or a context that has not been initialized.

Its fix is to verify three things before calling the rejoin API: the URL types config, the rejoin URL settings, and the context setup.